Viewing transaction data, managing customer profiles, tracking inventory, processing payments and analyzing sales patterns are five tasks that one Claude marketplace listing groups together. The listing says they are done by accessing Square's commerce platform, and the plugin it describes is Square. Someone who wants to track inventory or look at sales patterns on that platform through Claude would therefore be looking for the Square plugin.